**Starting fresh on lowering the bill for a Claude-powered product. One model or a crew of them, as a default?**

Default to one strong model at the right effort. On the cost-score plane, which plots what a configuration costs against how it scores on an eval, that setup beat every team shape in every measured comparison. Those comparisons ran on representative benchmark evals, so use the result to anticipate what you will see and re-measure on your app's own eval. A team deserves a preflight only in documented exceptions: an executor constrained to be cheap or non-Claude, a genuinely weak executor, or a task with a visible, checkable artifact. Otherwise, spend the search on model choice, effort and prompt.